Step 4 of Route A in the Binder Gauntlet guide (anthropics/life-sciences repository) is titled "Read along, or come back later." It gives four things to look for when reading the Claude Code transcript of a miniprotein binder design run. The first is whether the control sequences went through the screen before the candidates. The second is whether Claude noticed disagreement between the structure predictors and what it did about it. The third is whether the binder-gauntlet skill's checks changed a selection or were only written up at the end. The last is whether Claude wrote the output files early.